**Does the grader in the evaluator-optimizer recipe only see the answer? How would it know what was asked?**

It sees both. In the Claude Cookbook's evaluator-optimizer recipe (December 2024), where a second LLM call reviews what the first one generated, the Python function `evaluate` puts the evaluator prompt, the original task and the candidate answer into a single prompt. Here it is without its print statements:

```python
def evaluate(prompt: str, content: str, task: str) -> tuple[str, str]:
    full_prompt = f"{prompt}\nOriginal task: {task}\nContent to evaluate: {content}"
    response = llm_call(full_prompt)
    evaluation = extract_xml(response, "evaluation")
    feedback = extract_xml(response, "feedback")
    return evaluation, feedback
```

The helper `llm_call` sends the prompt to the model, and `extract_xml` pulls out a named tag. You get back `(evaluation, feedback)`: the verdict from the `<evaluation>` tag and the critique from the `<feedback>` tag.